# Troubleshooting: security-guidance reviews are not showing up in Claude Code

**Symptom.** You installed the security-guidance plugin, which has Claude review its own code changes for vulnerabilities during a Claude Code session, but one of its review layers never seems to run. The plugin has three layers: a per-edit pattern check that makes no model call, an end-of-turn review of the diff, and a review triggered by `git commit` or `git push`. The last two are the model-backed reviews.

**First step.** Open the plugin's diagnostics log before changing any settings:

```bash
cat ~/.claude/security/log.txt
```

The plugin records its runtime diagnostics in that file, so it is the place to start whenever reviews go missing.

**Common causes.** Three situations are common reasons for a layer to skip:

| What is true of the session | What happens |
| :- | :- |
| The working directory is not a git repository | The end-of-turn and commit reviews skip, because both need git state |
| There is no Anthropic authentication and no third-party provider configured | Every model-backed review skips, leaving only the per-edit pattern check |
| A `security-patterns.yaml` rule file exists but PyYAML is not importable | The plugin ignores that file |

**Remedies.** For the first cause, work inside a git repository. For the second, give the session Anthropic authentication or configure a third-party provider such as Amazon Bedrock or Google Cloud's Agent Platform; on those providers the model-backed reviews also need Python 3.10 or later. For the third, supply your rules as `security-patterns.json` in place of the YAML file.